Before any design step runs, a research software engineer finds she cannot copy input files to the cluster, because the small helper container that shares the storage never starts and reports a storage problem. In Binder Gauntlet's cluster setup (Anthropic's anthropics/life-sciences repository), that helper is the utility pod, which mounts the work volume and sleeps so `kubectl cp` and `kubectl exec` have somewhere to land. The troubleshooting table lists two likely causes when it is `Pending` with a volume event: the storage class does not support the access mode asked for, or a ReadWriteOnce volume is attached to another node. Running `describe pvc` and `describe pod` shows which. The guide prefers a ReadWriteMany storage class; otherwise every pod is pinned to one GPU node with a `kubernetes.io/hostname` selector.